After adding his company's source-control host to his Claude Code settings, Kwame, a mobile developer, isn't sure the edit took hold or whether the standard rules survived it. He has been comparing files by eye.

A single shell command shows the result for auto mode, the mode in which a classifier reviews tool calls instead of routine permission prompts:

```bash
claude auto-mode config
```

It prints the four lists, `environment`, `allow`, `soft_deny`, and `hard_deny`, with his settings applied where he set them and defaults otherwise. If Kwame set only `environment`, the other three lists still show their defaults.

The output is one JSON object in which each rule is a prose string. `claude auto-mode defaults`, which prints the rules built into Claude Code, uses the same format, so he can run both and compare. A list he set needs the literal `"$defaults"` entry to keep its built-in rules.